`ant`, the command-line tool, has a single token source when it targets Claude Models on Google Cloud (Anthropic managed): Application Default Credentials. It accepts no token provider, no credentials object, and no setting to skip authentication. It also matches the SDK client in not sending these requests to `--base-url` or `ANTHROPIC_BASE_URL`. The base URL flag for this offering is `--google-cloud-base-url`.